A library set to expect RS256 can turn away ID tokens from a Claude sign-in, because Anthropic signs them with ES256 until the app is switched to RS256 in the Claude Console. Sign in with Claude is in beta. To find out whether this explains a rejected token, look at two things side by side: the algorithm that the library or service is expecting, and the algorithm recorded in the token's header under `alg`.